**Redirecting Claude Code in the middle of a task**

A developer who sees Claude Code heading the wrong way does not have to wait for it to finish. They can interrupt it, supply extra context it was missing, or steer the model back toward what they want. These interventions are possible throughout the agentic loop, which is the name for Claude Code's repeating process of gathering context, acting and verifying the outcome.